At two in the morning, an on-call engineer for an online ticket seller has found the exact line where an order failed. She still cannot tell why the order was rejected.

Anthropic's October 28, 2025 article "Fix software bugs faster with Claude" explains this gap in log analysis. With tools like Splunk or ELK, a developer correlates error messages across services, follows request flows and pieces together the failure window. According to the article, this works when error messages clearly point to the problematic code and the logs carry enough business context.

The article names two limits. Production systems generate massive log volumes that need domain expertise to parse. Stack traces show where code failed, not why validation rules triggered or what external services returned. The engineer has hit the second limit: she has the location but not the reason.